A learner who wants one course that runs from a first API request through to agents will find eight subjects covered in sequence on Claude Academy. API access comes first, followed by prompt evaluation and then prompt engineering techniques. The middle modules treat tool use with Claude and Retrieval Augmented Generation. Features of Claude, the Model Context Protocol, and agents and workflows close the sequence. These eight modules form the course "Claude with Google Cloud's Vertex AI."